An architect presents floor plans to clients from her desktop, using a portal that Devon built on the Zoom Video SDK for Web. She wants to begin presenting, hold the picture while she hunts for a file, carry on, and finish.

Devon uses the Stream object's screen share methods. `startShareScreen(canvas, options?)` starts sharing. `pauseShareScreen()` pauses it, `resumeShareScreen()` resumes it, and `stopShareScreen()` stops it. Each returns `ExecutedResult`. Before starting, he calls `isStartShareScreenWithVideoElement()`, which returns a boolean that tells him whether to use a video element or a canvas.

```typescript
const useVideo = stream.isStartShareScreenWithVideoElement();
await stream.startShareScreen(useVideo ? videoElement : canvasElement);
await stream.pauseShareScreen();
await stream.resumeShareScreen();
await stream.stopShareScreen();
```